**Where does the recording physically happen for Compliance API local sessions, given that the app runs on my laptop?**

On Anthropic's servers. A local session is a conversation in an app such as Cowork or Claude Code on a Claude Enterprise user's machine, and Anthropic records it server-side as the client's requests reach the Claude API. Nothing gets installed on the device, and nothing is gathered beyond what the client was already sending.

That design sets the limits of a transcript. It shows what Claude was asked to do and what it returned, rather than what happened on the machine. File and network activity is visible only through tool calls and tool results. Anything that never reaches the API, such as a local file the session never sent, is not captured.